**Experienced with KMS, new to EFS. Which statements let the ingest, read and maintenance roles use the bucket key, and under what condition?**

The key is `RetentionKey`, the KMS key that encrypts an Enterprise Frontier Safeguards (EFS) customer-held Amazon S3 bucket. Each of the three roles has one statement for it:

| Role | Sid | Actions |
|---|---|---|
| ingest | `EncryptThroughS3` | `kms:GenerateDataKey`, `kms:Decrypt` |
| read | `DecryptThroughS3` | `kms:Decrypt` |
| maintenance | `EncryptAndDecryptThroughS3` | `kms:GenerateDataKey`, `kms:Decrypt` |

All three share this condition:

```yaml
Condition:
  StringEquals:
    kms:ViaService: {"Fn::Sub": "s3.${AWS::Region}.${AWS::URLSuffix}"}
```

The roles can therefore encrypt or decrypt with the key only when the request goes through Amazon S3. Despite its name, `EncryptThroughS3` includes decrypt, and read is the one role here without `kms:GenerateDataKey`.